**Decision guide: getting a plugin to colleagues in Claude**

Team and Enterprise organizations have several routes for adding a plugin, and they reach different people.

**You are a member who wants it for yourself or a few others.** Upload it through your own Customize menu. It installs only for you and isn't distributed to the organization. Sharing with specific colleagues or groups is possible if your organization has sharing turned on.

**You are an owner with a plugin file in hand.** Go to Organization settings > Plugins & skills, click "Add," then "Upload a plugin," and select "Add to an existing marketplace." The file must be a valid ZIP no larger than 200 MB, a cap enforced both client-side and server-side. An upload also bounces when the marketplace has reached 1000 plugins, or when skill and plugin scanning is on and flags it for malicious content.

**You are an owner whose plugins live in Git.** Sync a marketplace from GitHub or GitLab. The ceiling is the same 1000 plugins per marketplace, and each sync operation times out after 30 minutes.

**Your sync can't fetch some plugins.** The sync may fail with "External plugin source type is not supported. Supported types: git-subdir, github, url", or skip plugins kept in private repositories that it can't reach. Two fixes exist:

- Move the plugin folders into the marketplace repository, change each entry's `source` in `marketplace.json` to a relative path such as `"./plugins/my-plugin"`, then push and re-sync.
- Upload the affected plugins one by one through the organization settings route above. The Customize menu is no substitute, since it wouldn't distribute them.